Every click on "Analyze my workout" in a fitness-coaching app makes the Ruby controller define a brand-new AI coach, with identical settings each time, before it starts any work.

In Claude Managed Agents, an agent is a persistent object that holds `model`, `system_` and `tools`. It is created once with `client.beta.agents.create`, and the ID that call returns is stored. Each later run, called a session, refers to that stored ID. `agents.create` does not belong in the request path; in production it belongs in setup.

The developer moves the create call into a setup script, saves `agent.id` in the app's configuration, and leaves only session creation in the controller:

```ruby
session = client.beta.sessions.create(
  agent: stored_agent_id,
  environment_id: stored_environment_id,
  title: "Workout analysis"
)
```

Both variables hold IDs saved during setup, and every `client.beta.sessions.create` call reuses them.